**Q: We've been running the business pulse for about a month and it's green nearly every time. Does that mean it's time to adjust the cutoffs?**

Yes, that is when to look at them. The thresholds file for the business-pulse skill in Anthropic's Small Business plugin advises revisiting the cutoffs after 4 weeks of use. It describes the defaults as conservative starting points and says a healthy business will feel like it is always green under them. Its advice is to tighten the thresholds so they reflect where the owner actually wants to act. The values to edit are in the skill's `reference/thresholds.md` file.